**FAQ: extracting form fields from images with the Claude API**

*Can Claude tell me where a field sits on a scanned form, and not only what it says?*

Yes. Claude can find regions of an image, label them, and report a bounding box for each, meaning the rectangle that encloses the region. Form fields are one case, and tables, chart elements and UI components are others. The same ability serves OCR pipelines, chart parsing, UI element location and any job in which your code acts on one part of a picture.

*What units should I ask for?*

Ask for absolute pixels, and say so in the prompt, for instance: "Return the bounding box of each form field as `[x1, y1, x2, y2]` (top-left and bottom-right corners) in pixel coordinates."

*My database stores positions on a 0 to 1000 scale. Can Claude answer on that scale?*

Avoid asking for it. Normalized coordinates are a format in which Claude does not work well. Collect pixel values and let your own code convert them.

*How do I avoid parsing numbers out of sentences?*

Use structured outputs and define a schema, such as an object that holds one four-number array for each detected element. A reply could then look like this:

```json
{"name_field": [40, 120, 400, 160], "date_field": [40, 200, 220, 240]}
```

*Which way do the axes run?*

The point `(0, 0)` is the image's top-left corner. Moving right raises x, and moving down raises y. In the reply above, the date field lies below the name field because its y values are larger. These positions refer to the image Claude processed, which may be a resized version of your upload.